**Q: I've been blacking out text in Acrobat for years. I assume Omitly's redaction feature for Claude only looks at untouched PDFs and has nothing to offer once a file has been redacted. True?**

That assumption is mistaken. The Omitly plugin in the Claude marketplace includes omitly-redaction, and its listing gives it two jobs that apply here.

The first is to check a local PDF for sensitive content that is still exposed or recoverable before the file leaves the machine. The second is to re-check a PDF that has already been "redacted", a word the listing itself puts in quotation marks. The listing's examples of such files are PDFs with black boxes, PDFs with black bars, and PDFs redacted in Preview or Acrobat. A file redacted in Acrobat is therefore one of the cases that omitly-redaction names directly.